# Worked example: two tabs in a Claude Code mod's pane

**Goal.** A Claude Code mod (a plugin with JavaScript hooks) has opened a pane with the `id` `hello-tabs`, and the pane should offer two tabs switched with the keys `1` and `2`.

**Approach.** Each tab is a `Button`, the two buttons sit in a row, and a module-level variable named `tab` records the active one.

```javascript
const PANE = 'hello-tabs'
let tab = 'one'

export function register(on) {
  on('ui.render', { component: 'Pane' }, async ($, e, next) => {
    if (e.requestId !== PANE) return next(e)
    const { Box, Text, Button } = $.ui.resolve(e)

    const tabButton = (name, label, hotkey) =>
      Button({
        key: 'tab-' + name,
        label,
        hotkey,
        plain: true,
        dimColor: tab !== name,
        onPress: () => {
          tab = name
          $.ui.invalidate('ui.render')
        },
      })

    return Box({
      flexDirection: 'column',
      children: [
        Box({
          flexDirection: 'row',
          columnGap: 3,
          children: [tabButton('one', 'One', '1'), tabButton('two', 'Two', '2')],
        }),
        Text({ children: [tab === 'one' ? 'This is the first tab.' : 'This is the second tab.'] }),
      ],
    })
  })
}
```

**Reading the code.** `$.ui.resolve(e)` supplies the elements the app can draw. The hook returns a tree of them: an outer `Box` with `flexDirection: 'column'`, an inner `Box` with `'row'` and a `columnGap` of 3, and a `Text` whose `children` hold the string. Each button has a `key`, a `label` and a `hotkey`, sets `plain: true`, and turns on `dimColor` when its tab isn't the open one.

**Tracing a press.** Pressing `2` runs that button's `onPress`, which sets `tab` to `'two'` and calls `$.ui.invalidate('ui.render')`. Claude Code runs the hook again. The new tree dims the first tab and shows the second tab's content under the row. All interactive drawing in mods uses this same loop of state change followed by a new render.